**Q: When a marketplace setting changes, can I get the before and after values from the Claude Compliance API?**

You can. A `marketplace_updated` activity in `GET /v1/compliance/activities` records an admin's update to an organization marketplace, and each entry in its `updates` array describes one setting change with three fields. `type` names the setting and is either `default_installation_preference` or `unspecified`. `previous_value` is the value immediately before the change, and `current_value` is the value immediately after it.

Empty strings carry meaning. `previous_value` is empty when the setting was not set before, and `current_value` is empty when the setting is no longer set. This entry shows a default installation preference being set where none was set before:

```json
{
  "type": "default_installation_preference",
  "previous_value": "",
  "current_value": "available"
}
```